**Which event type do I subscribe to for changes to a single memory inside a Claude Managed Agents memory store?**

None exists. Individual memories and memory versions emit no webhook events in the Managed Agents beta. Only the store itself does.

That stays true on deletion. Removing a store cascades to its memories and memory versions, but no per-memory events go out, and one `memory_store.deleted` event is the whole signal. It also fires when you delete a store that was already archived. Don't follow it with a `GET` as you would for most webhooks, because no object is left to fetch. Treat the event itself as final.